**Returning documents or search results in Go**

A Go tool that needs to return a document inside its tool result depends on release 1.11.0 or later of `anthropic-sdk-go`, which added that support on 2025-09-05. Representing search results as content has an older history in the Anthropic Go SDK, with work on search result content blocks shipping in release 1.5.0 on 2025-07-03 and in release 1.8.0 on 2025-08-08.